The first Terraform run at a veterinary clinic chain stops before touching a single Slack channel. The developer pasted in an admin key left over from another project and isn't sure which organization it came from.

To manage Claude Tag (beta, Claude Enterprise organizations only), the Anthropic Terraform provider needs two things that match. The first is the Claude Enterprise organization's ID, set as `organization_id` in the provider block:

```hcl
provider "anthropic" {
  organization_id = "<your Organization ID>"
}
```

To find it, make that organization the active one in claude.ai and open **Settings > Account**, where it appears as **Organization ID**.

The second is an Enterprise Admin API key for that same organization. If the key belongs to a different organization, the organization pin stops the provider. For the clinic chain, the fix is to confirm the ID and supply a key that belongs to that organization.